Uploads in the Claude Plugins API, meaning Create a plugin and Create a version, cannot be deduplicated with an `Idempotency-Key`, since none of the API's endpoints accepts one. Sending a failed upload a second time can therefore leave two versions that hold the same files, and a single version cannot be deleted afterward. Read the HTTP status of the failed request before resending, because it is the first indication of whether the files were stored.